**Q: I already filter Claude Code hooks on Bash commands with an `if` condition. How do I do the equivalent for commands run by the Monitor tool?**

Use the same pattern with the Monitor tool's name. Claude Code 2.1.314 changed hook `if` conditions so that they match the Monitor tool's shell commands the way they match Bash's. The two forms sit side by side like this:

```
Bash(tail *)
Monitor(tail *)
```

The first condition matches against the Bash tool's commands. From 2.1.314, the second matches against the shell commands of the Monitor tool in the same manner. The `tail *` pattern is one example, as the change applies to `if` conditions of this kind.